**Reviewer's questions for a deck built with the pitch-deck skill**

The pitch-deck skill, in the Pitch Agent plugin of Anthropic's financial-services repository, tells Claude how to populate investment banking PowerPoint templates. Its rules supply answers to the questions a reviewer would ask.

*What happens last before delivery?* The template population workflow ends at Phase 5, Final Verification, in which Claude runs through the skill's Final Quality Checklist.

*Why is a yellow box full of real numbers a defect?* It is Anti-Pattern 1. A colored instruction box is the placeholder itself and only says what content goes in that spot, so replacing its guidance text with data while keeping the box copies the placeholder's format. The recognition test is large colored rectangles filled with data text.

*Which color pairings count as readable?* The skill's examples are black or dark text on white, light gray or light yellow, and white or light text on dark blue, dark green or black.

*How wide is a footnote box?* About 24cm on a 4:3 slide and about 32.5cm on a 16:9 slide, in keeping with the rule that content stays inside the slide edges.

*When is a box too dense?* The ceiling is 6-7 bullets per content box and 2 lines per bullet. A single word stranded on a new line is not allowed, and parenthetical examples sit on the same line or indented beneath it.

*What must line up?* Horizontally adjacent boxes share top position, internal padding and height where possible. Vertically stacked boxes share left margin position, bullet indentation, text start position and width.

*What if a metric repeats across slides?* Figures, formatting and terminology stay identical, an update on one slide is applied to all occurrences, and slides are cross-referenced during validation.